Rollout teams that want to see how other organizations adopted Claude Cowork can read four customer guides linked from Claude Academy. The figure of 89% active usage in eight weeks, achieved with Claude Enterprise in AWS Marketplace, belongs to Jamf. Delegating real work to Cowork in marketing and engineering teams is the Zapier story. Scaling Cowork is discussed by product and marketing leaders at HubSpot. Turning Cowork into shared firm infrastructure is what a $2 billion venture fund did.